Launch day for a ticket-triage agent at a ski resort is three weeks off. The agent works on an engineer's laptop, and the draft plan says to copy the same Docker Compose setup to a larger server and leave it running all season.

For production, Anthropic recommends a different deployment of self-hosted Claude Managed Agents: the two Helm charts that come with the release, deployed on Kubernetes. The Compose stack, which runs the server, its PostgreSQL database and the workers on one machine, is for development and not for production. It serves plain HTTP and by default publishes port 8400 only on the Docker host's loopback address, `127.0.0.1`. A larger server changes neither of those.

The engineer keeps Compose on the laptop for development and rewrites the launch plan around Kubernetes and the release's two Helm charts.